`platform.claude.com/data-controls/privacy` is the Data privacy page of the Claude Console. There, an admin of an eligible organization enables HIPAA-ready Claude API access by reviewing and executing Anthropic's standard business associate agreement (BAA). A user who cannot open the page or find the option should ask an organization admin to enable it. An organization that requires a negotiated BAA contacts the Anthropic sales team instead.